**Briefing: questions awaiting owners in the support-desk example**

The plan written for the 2026-10-09 as-tool run of the support-desk example, in Anthropic's repository anthropics/single-agent-loop-kit, ends with questions for the teams in its scenario. In that run the `diagnostics` subagent became a tool called by the router.

- **Diagnostics team.** Can `fetch_device_logs` filter by level, or return only ERR and WARN lines? If so, the plan would fold `diagnostics` away in favour of a better tool and treat the as-tool change as a stopgap.
- **Orders and shipping teams.** Lines `router.md:17` and `router.md:18` contradict each other. Which behaviour is wanted for "when will it arrive" when the customer gives only an order number?
- **Returns team.** Should `create_return` reject an ineligible order on its own, so that `returns.md:15` is no longer the only guard?
- **Account team.** Can `get_account` and `update_shipping_address` return a masked address?
- **Brand.** Is the 2024 closing line at `router.md:23` still wanted on every reply?
- **Harbor Mutual.** This outside insurer runs the `claims` subagent. It is asked to confirm that the claim record must be the customer's own conversation with its agent, because the requirement appears only as a code comment at `subagents.py:67-70` and not as a readable contract.
- **No named team.** Who owns the router prompt, given that the repo records no owner? Is the two-day trace window, 2026-09-01 to 2026-09-02, typical traffic?

`claims` itself was flagged and not edited. It is run by Harbor Mutual rather than Tamberwick and must carry a multi-turn conversation with the customer, so its handoff stays.